**Custom tool calls closed by the server**

A custom tool call, announced by `BetaManagedAgentsAgentCustomToolUseEvent` in a Managed Agents session (beta Claude API), can be closed by the server before the client answers it, for example at an interrupt. This can happen whether or not the event carried `evaluated_permission`. A result for the event's id, one that the client did not send, then appears on the thread that made the call. At that point the call is over. The client does not start the tool, stops it if it is running, and sends nothing more for that id.